**Choosing between the two Agent Proxy incident procedures**

How much may have been exposed decides which incident procedure fits a Claude Code self-hosted Agent Proxy. When the suspicion is limited to the Agent Proxy key, the leaked-key response applies. When it reaches further, for instance to the proxy's cloud identity, to its Secrets in Kubernetes, or to other files belonging to the proxy, set that procedure aside and use the response for an exposed Agent Proxy machine.